"These people never entered the trial, so why keep anything on them?" a site administrator asks a regulatory affairs specialist. They are discussing screen failures, meaning participants who consented but did not meet the criteria during screening. The specialist points to the example text in Section 5.4 of the NIH-FDA Phase 2/3 clinical trial protocol template, included in the clinical-trial-protocol skill of Anthropic's anthropics/healthcare repository. It says a minimal set of screen failure information is required for three purposes: transparent reporting of these participants, meeting the Consolidated Standards of Reporting Trials (CONSORT) publishing requirements, and responding to queries from regulatory authorities. The minimal set is demography, screen failure details, eligibility criteria and any serious adverse event (SAE). As example text, the wording is a guide that protocol writers customize as needed.